**Q: People keep recommending "simple compaction" for Claude. What does that actually mean?**

You send the summary and the new turn, and replay nothing older. Because no earlier turns come along, no thinking block is left pointing at a history that was rewritten. That matters on models with preserved thinking, such as Claude Sonnet 5.5, where each thinking block must match the conversation that produced it. Schemes that keep recent turns verbatim after a summary, or swap a background summary in later, fail that check on the affected turns. Simple compaction is one replacement. The other is server-side compaction or context editing, where your product can use them; the check compares the conversation as you sent it, so the API's own threshold compaction and context editing never count as edits.